The `session.status_run_started` event is the trigger in the webhook-triggered pattern for self-hosted Claude Managed Agents (beta) workers. When it arrives, your handler wakes and begins polling the queue for work. The SDK workers in Python, TypeScript and Go support this pattern. The `ant` CLI worker does not. Receiving the event requires a webhook endpoint that Anthropic can reach.